**Interview question with a model answer: "Where would each part of a Claude agent system live?"**

*Prompt given to the candidate:* A company wants an agent that answers internal support tickets using several tools. Explain which Anthropic products you would consider and how you would manage the setup.

*A strong answer:*

"First I'd ask who runs the agent loop, the cycle of calling Claude, executing tools, and continuing. With the `ant` CLI, a client SDK, or one of Anthropic's libraries, that job is ours: we send every request to the Claude API and handle every response. If we want the loop, tool execution, and runtime supplied, three higher-level products do that.

"Claude Code is an agentic coding tool for delegating coding tasks to Claude, so it suits the engineers building the system more than the ticket agent itself. The Claude Agent SDK is for agents that run in a process we operate. Claude Managed Agents runs them in Anthropic's managed infrastructure. The choice between those last two depends on whether we want to host the process.

"Picking Managed Agents wouldn't rule out a client SDK. Anthropic's client SDKs cover Managed Agents as well as the Messages API. They also reach most of the Admin API, though not all of it, so I'd confirm each administrative operation before relying on it.

"For setup, the `anthropics/anthropic` Terraform provider manages Claude Platform resources such as workspaces and agents declaratively, as code. For shell scripts and quick interactive checks I'd use the `ant` CLI."

*What interviewers listen for:* the candidate separates do-it-yourself API calls from agent products, says "most" rather than "all" of the Admin API, and assigns workspace and agent definitions to Terraform.